**An owner is about to archive the value `legacy-app` on one of our Claude tag keys. What should I expect from the Admin API afterward?**

Projects tagged `legacy-app` stay as they are, and the Admin API (project tags are in beta) continues to return that tag for them. Archiving a value or a whole tag key changes no project.

The difference shows up when you write. You can no longer set `legacy-app` on a project that doesn't already carry it. Sending it to a project that does carry it succeeds every time and changes nothing, and the same holds if the tag key itself gets archived.